**Does the Claude Academy course "Introduction to subagents" only cover definitions? I already know roughly what a subagent is, so I'm not sure it's worth my time.**

It goes beyond definitions and teaches four skills. You learn to explain how Claude Code subagents work: how a separate context window is spun up, how inputs flow in, and how summaries come back. You learn to create custom subagents by asking Claude to write them, for workflows like code review and documentation generation. The course also covers designing reliable subagents with structured output formats, obstacle reporting, and limited tool access. Finally, it teaches you to decide when subagents help most and to recognize the common anti-patterns to avoid.